# Design note: one authoring machine for a mixed Claude Desktop on 3P fleet

**Context.** Our fleet runs Claude Desktop with third-party inference on Macs managed by Jamf and Windows PCs managed by Intune.

**Decision 1: author in the app.** We build the configuration in Claude Desktop's in-app configuration window, the recommended method. It checks values on entry, tells us which fields our inference provider requires, and works out the network egress allowlist for the settings we choose.

**Decision 2: keep one machine free of the deployed profile.** When a managed profile sets any key other than app-behavior keys, the window on that device becomes read-only and shows what was deployed. New configurations therefore have to be authored on a device without such a profile.

**Decision 3: which exports go where.** All of these come from the window's **Export** menu:

| Recipient | Export |
| - | - |
| Mac administrators (Jamf) | `.mobileconfig` profile, usable with any macOS MDM |
| Windows administrators (Intune) | `.reg` policy file, also usable with Group Policy or any Windows MDM |
| Network team | Firewall allowlist (`.txt`) |

**Alternative considered.** The menu also offers two schema-only templates. With the ADMX template (`.zip`) for Intune or Group Policy, an administrator types the values into the management console. With the Profile Manifest (`.plist`), the values go into a profile editor such as iMazing Profile Editor or ProfileCreator, which builds the profile that the MDM installs. We chose the profile and policy file so that values are entered once, in the window that validates them.